**Q: If an MCP server re-asks whenever the answers are incomplete, couldn't an attacker keep sending junk and loop it forever? That seems like a fresh hole.**

The abuse is possible, but it isn't new. Model Context Protocol SEP-2322 (Multi Round-Trip Requests, Final, created 2026-02-03) acknowledges that a malicious client could intentionally put incorrect information in `inputResponses`, its answers to the server's input requests, making the server request the same information repeatedly and generating load. Malicious clients could already generate load by sending malformed requests, so the workflow does not introduce the concern.

Server implementors can protect themselves with standard techniques like rate limiting and throttling. The SEP is kept as a historical record of the accepted design, and authoritative requirements live in the current MCP specification.